**`claude install` and PATH order: using native Claude Code when the npm copy won't uninstall**

`claude install` creates the native Claude Code launcher at `~/.local/bin/claude`. It is the first step when `npm uninstall -g` fails with a permission error on macOS or Linux, and you need it only if that file is missing. Next, use `export PATH` in Zsh or Bash to move `~/.local/bin` to the front of PATH, even when the directory already appears there. Finally, open a new terminal and run the check below. The first entry should be `/Users/you/.local/bin/claude` or `/home/you/.local/bin/claude`.

```bash
which -a claude
```